**I'm new to building agents. When Claude restarts a half-finished project with an empty context, what should my opening instructions say?**

Be prescriptive: spell out exactly how Claude should begin in the fresh context window. These example instructions cover location, history, and a working check:

```text
Call pwd; you can only read and write files in this directory.
Review progress.txt, tests.json, and the git logs.
Manually run through a fundamental integration test before moving on to implementing new features.
```

The first line sets the directory that Claude may read and write. The second points it to the saved state: `progress.txt` holds freeform notes, `tests.json` tracks the tests, and git records what was done. The third has Claude exercise basic functionality before it adds anything new.